**Q: Claude's memory import skipped something I care about. Do I have to redo the whole import?**

No, you can add that one item directly. These steps are for the legacy memory experience in the Claude apps, which you have if the updated Settings layout shows a "Generate memory from chat history" setting:

1. Go to Settings > Your Claude.
2. Select "Open" or "Manage" next to Claude's memory.
3. Add the information as an edit.

This works for any specific information you want in Claude's memory, including personal details that the import dropped because memory focuses on work-related topics. If you have the older Settings layout, go to Settings > Capabilities and click "View and manage memory" instead.